**For context editing on the Claude API, what can the server actually clear, and are the options a package deal?**

Server-side context editing (beta, header `context-management-2025-06-27`) offers two strategies:

- Tool result clearing, identified as `clear_tool_uses_20250919`, removes old tool results from the conversation history.
- Thinking block clearing, identified as `clear_thinking_20251015`, manages thinking blocks from earlier assistant turns.

Both run in the API rather than in your SDK, and the edits are applied before the prompt reaches Claude. They are not bundled: each strategy can be configured independently. An agent that piles up search results can have its tool result clearing set up to suit that workload, while thinking block clearing is configured separately according to how much earlier reasoning the agent should keep.